**A note to a new teammate about speeding up Claude**

Welcome aboard. Sooner or later someone will ask you to "just turn thinking off" in one of our Claude integrations, so here is how to think the request through. Thinking is the reasoning Claude does before answering, and three different controls touch it.

Ask first what the person wants. If the goal is quicker or cheaper replies, lower the effort setting. That leaves Claude able to think when the occasional hard request arrives. If the complaint is only that users can see thinking text, set `display` to `"omitted"` in the thinking configuration, which hides that text from them.

Actually switching thinking off is the narrow third option. It cuts time and tokens on short, routine work, and it costs quality on anything with several steps. Plenty of models refuse it altogether, which is another reason to try effort first. I agree to it in two situations. In one, somebody has timed a short task at `low` effort and the numbers show that it is still too slow. In the other, the code was written and tested with no thinking, and we need it to stay that way until we can test it again.

Check which product the integration uses, too. The off switch belongs to the Messages API alone. Managed Agents keeps thinking on at all times, so for an agent the thing to adjust is the effort on the agent's model.